Two departments at a natural history museum share one budget line for an upcoming exhibition. Finance wants spend by budget line, and department heads want it by department. The museum's developer worries that each claude.ai project can carry only one classification.

With Claude Enterprise project tags (beta), a project can have several tags, with one value for each tag key, the category being reported on. The curators' project gets `cost_code` set to `CC-4410` and `team` set to `research`. The loan-agreements project gets `cost_code` `CC-4410` and `team` `legal`. A report grouped by a tag key adds up usage and cost by value. Grouped by `cost_code`, both projects land in one `CC-4410` total. Grouped by `team`, they fall under separate totals. A single project can't hold two `cost_code` values, since each tag key allows one value per project.